Among the Claude Managed Agents webhook types, `session.budget_reached` reports that a session reached its budget and paused. Anthropic emits it at most once for each budget value, so it is not repeated while the budget stays the same. Budget amounts are expressed in cents, so a budget of "500" is $5, and that value yields no more than one such event for the session. The limit applies to the event and not to deliveries: an endpoint can still receive the same event more than once and should dedupe on the top-level `id`.